**Q: I'm new to this. My Claude skill has several files, but I only edit one of them regularly. Can I list just that one in `anthropic_beta_skill`?**

No, declare every file. With the Anthropic Terraform provider's `anthropic_beta_skill` resource, a new version of the skill contains only the files declared in the resource, so anything you omit is absent from that version.

Each file gets its own `file` block. All files go in one top-level directory, with `SKILL.md` at the root of that directory. In this example the directory is `sql-style`:

```terraform
file {
  path   = "sql-style/SKILL.md"
  source = "${path.module}/sql-style/SKILL.md"
}

file {
  path    = "sql-style/conventions.md"
  content = "- lowercase keywords\n- one clause per line\n- prefer CTEs\n"
}
```